Deleting a scheduled task removes more than the task. When a user in a Claude Enterprise organization deletes one, the sessions that its runs started are deleted too, where a session is a single conversation with Claude. The Compliance API cannot recover those sessions, and its remote session endpoints, which return cloud sessions, do not return a session after deletion.